An architecture studio has pointed its drawing-export agent at a workstation in the office. Nothing has errored, but the developer would like visible evidence that commands execute on that machine and not in Anthropic's cloud sandboxes.

Claude Managed Agents (beta) allows a quick test for a self-hosted sandbox. Send the session this task: `Write the output of "uname -a" to hello.txt in your working directory.` Then read the file on the worker host, the machine whose worker process runs the tool calls. With the `ant` worker started in the usual working directories:

```bash
# Linux
cat /workspace/hello.txt

# macOS
cat ~/workspace/hello.txt
```

On Claude Models on Google Cloud (Anthropic managed), where you write your own worker, look in that worker's working directory instead. If the file describes the workstation's own kernel, the agent's tool calls ran on that workstation.